**I figured a Claude Code self-hosted runner ignores permissions checked into a repo unless I opt in. Right?**

It's the reverse. `--trust-workspace [bool]` (env var `SELF_HOSTED_RUNNER_TRUST_WORKSPACE`) is on by default, so the runner honors a repository's `permissions.allow` and `additionalDirectories`. Set it to `false` to ignore both. That value also ignores the repository's hooks on v2.1.319 or later, and its `model` and access-granting `sandbox.*` keys, such as `sandbox.network.allowedDomains`, on v2.1.339 or later.

```bash
claude self-hosted-runner --trust-workspace false
```

If you launch sessions through a wrapper script or a runner `command` hook, it must pass on `CLAUDE_CODE_IGNORE_PERSISTED_TRUST`, or it can undo `false`. Self-hosted environments are in public beta on Team and Enterprise plans.